**`key matches`: the key result for an MCP tunnel certificate**

`key matches` is the output that confirms `tls.key` belongs to `tls.crt` when you check your own server certificate for a Claude Enterprise MCP tunnel. Run this with OpenSSL 3 where you keep both files:

```bash
[ "$(openssl x509 -in tls.crt -noout -pubkey)" = "$(openssl pkey -in tls.key -pubout)" ] && echo "key matches"
```

The key check passes only when those words print and no passphrase prompt appears.